Tidying her home directory, Hannah finds a folder named after an automated job that she removed from the app last month. The backend developer suspects that the removal failed.

This is expected behavior in Claude Code Desktop. Deleting a local scheduled task removes the task, but the folder holding its `SKILL.md` file, which contains the task's prompt, stays on disk. By default the folder is here:

```
~/.claude/scheduled-tasks/<task-name>/
```

If the `CLAUDE_CONFIG_DIR` variable is set, the folder is at `scheduled-tasks/<task-name>/` under that directory instead.

Since **Delete** on the task's detail page leaves this folder in place, getting rid of it is up to Hannah. She checks whether she has set `CLAUDE_CONFIG_DIR`, goes to the matching location, finds the folder with the old task's name, and deletes it herself.